# How to choose the directory for a background session in Claude Code

Agent view is the Claude Code screen, opened with `claude agents`, that lists your background sessions and lets you dispatch new ones. It is in research preview, so its interface and keyboard shortcuts may change. A session you dispatch runs in the directory you opened agent view from unless you aim it somewhere else.

**Open agent view in the target directory.** New sessions then run there by default.

```bash
cd ~/code/api
claude agents
```

**Open it in a parent directory and mention a child repository.** Launch from `~/code`, then write a prompt with `@<repo>`, such as `@api investigate the flaky test`. Typing `@` lists these directory targets:

- Git repositories one level below the launch directory
- Registered git worktrees of the repository you launched from, provided they live inside its directory tree. The ones Claude creates under `.claude/worktrees/` are an example. Each is labeled with its checked-out branch.
- Any directory that already has a session in the list

Directories with a space in their name are left off this list.

**Start the session from the shell.** Change into the directory and pass the prompt to `claude --bg`:

```bash
cd ~/code/api
claude --bg "investigate the flaky test"
```

**Dispatch into a directory group.** `Ctrl+S` switches the list's grouping between state and directory. While the list is grouped by directory, a prompt goes to the directory of the selected row. Select the group you want, type the task and press `Enter`, with no path to retype.